**The fewest arguments for a request on your own bill**

One extra argument turns an ordinary Python Messages call into an operator-paid request that is tied to a customer's user profile in the Linked billing beta. No `betas` list and no `billing_policy` are needed:

```python
import anthropic

client = anthropic.Anthropic()

message = client.messages.create(
    model="claude-opus-5-6",
    max_tokens=1024,
    messages=[{"role": "user", "content": "Hello, Claude"}],
    user_profile_id="uprof_01HV9Z",
)

for block in message.content:
    if block.type == "text":
        print(block.text)
```

That argument is `user_profile_id`. Expect a `linked_billing_required` refusal instead of a reply if Anthropic has limited your organization to billing customers.